The marina's berth-booking agent, built on Claude Managed Agents, is about to get saved notes on boats and skippers. Its developer begins hand-writing prompt text that spells out a folder location, then wonders whether the agent will be told anyway.

It will. With a memory store (beta), the persistent collection of text documents mounted as a directory in the session's sandbox, the agent is informed in two ways. The platform automatically adds a note describing each mount to the system prompt, so the agent knows where to look. The store's `description` is also passed to the agent to say what the store contains, so the developer's effort belongs there:

```python
store = client.beta.memory_stores.create(
    name="Berth Notes",
    description="Boat dimensions and each skipper's berth preferences.",
)
```

This Python call creates the store. On Amazon Bedrock, the agent uses service-run memory tools instead of a mounted directory.